**Hi! My research agent works on one topic over several days, and I paste Monday's findings into Tuesday's prompt by hand. Anything built for this?**

The Claude API memory tool fits that job. It lets Claude store and retrieve information across conversations by keeping it as files in a `/memories` directory. Those files persist between sessions, so findings that Claude writes on Monday can be read, updated or deleted on Tuesday. It's a client-side tool, meaning your own implementation controls the storage behind that directory.

One firm limit applies to what goes in. Never store API keys, passwords, tokens or other secrets in memory files. If the agent uses a key to reach a data service, the notes about its findings can go in memory and the key cannot.